For the Claude Office add-in to work in Outlook against an Entra app that the customer registered, the app needs read-write mail access, read access to calendars, people and the user, and offline access. In Microsoft Graph terms, the claude-for-msft-365-install plugin names these as `Mail.ReadWrite`, `Calendars.Read`, `People.Read`, `User.Read` and `offline_access`. All five are of the Delegated type and are selected under Microsoft Graph on the app's API permissions page.